A `compaction` block is the part of a Claude Messages API response that carries the summary generated by threshold compaction (beta), which summarizes older context at a token threshold. The block also matters afterward. Once a later request includes it in the messages, the API automatically drops every content block that comes before it and continues the conversation from the summary.